At a robotics firm, Aiko's custom script fetches repositories for each Claude Code session. She enabled automatic saving before sessions are released, yet engineers still return to find those repositories without their commits, and half-finished edits missing elsewhere.

Aiko operates a Claude Code self-hosted environment (public beta on Team and Enterprise plans). The flag she set on her runners, `--push-outcome-on-release`, makes a best-effort push of a session's outcome branches so that a resumed session starts from those commits. It leaves gaps that match both complaints.

Uncommitted changes are still lost on resume, so sessions should be prompted to push their work. Repositories checked out through a `checkout` lifecycle hook, which is what her script is, aren't pushed by the flag at all. To save them, Aiko snapshots those repositories from the runner's `post-session` hook.